Dividing character count by four is how a wedding speech editor guesses the size of a draft before sending it to Claude. The Java developer would like a real number instead.

Token counting in the Claude API provides one. The Claude Java SDK gives it a dedicated params type, `MessageCountTokensParams`, separate from the `MessageCreateParams` used to generate a reply. Set the model, add the message, and pass the result to `client.messages().countTokens(...)`:

```java
import com.anthropic.models.messages.MessageCountTokensParams;

long tokens = client.messages().countTokens(
    MessageCountTokensParams.builder()
        .model("claude-opus-5-6")
        .addUserMessage(speechDraft)
        .build()
).inputTokens();
```

`countTokens(...)` returns a result object, and `.inputTokens()` on that object yields the count as a `long`. The example names Claude Opus 5.6 (`claude-opus-5-6`). The editor can compare `tokens` with whatever size limit it sets for drafts.